A student has just opened a folder in VS Code for a class assignment and has no file open yet. She remembers clicking a small Claude icon at the top right of the editor yesterday and wants to start a conversation before she picks any file.

The Claude Code extension for VS Code has two separate entry points to its chat panel, the place where she reads and writes her conversation with Claude. The Claude icon at the editor's top right opens the panel while a file is open. The **Claude Code** entry in the Status Bar opens it in either case, file or no file. So she can click **Claude Code** in the Status Bar right away, or open any file first and then use the editor icon.